**Q: I like short aliases, so I put `const ui = $.ui` at the top of my hook. Now my Claude Code mod fails with "$.ui is used as a value". Isn't that ordinary JavaScript?**

It is, but Claude Code runs static analysis on a mod's hooks module (its entry file) to find every hook and call, and that analysis needs calls spelled out. `$` is the mods API, and each call must be written in full: `$`, the namespace, then the method.

```javascript
// Fails: $.ui is used as a value
const ui = $.ui

// Written in full
$.ui.invalidate('ui.render')
$.store.get('notes')
```

Three patterns are off limits for `$` and its namespaces: assigning them to a variable, destructuring them, and indexing them with a computed name. `claude plugin validate` runs the same analysis. Mods need Claude Code v2.1.287 or later.